**Q: Our users keep seeing a "Pick up where you left off" message when they start a new chat in Claude Desktop on 3P. What triggers it, and can I get rid of it?**

The **Pick up where you left off** prompt shows in a new chat or task when Claude Desktop on third-party (3P) finds earlier Claude sessions on the computer that the user hasn't imported. Clicking **Start import** on the prompt opens **Settings > Import & export**, the page where the **Import from Claude** wizard is launched.

As an administrator, you can hide the prompt by setting `bannerBehavior` to `off` under `claudeAiImport`, the import setting in the managed configuration.